**The inclusion proof came back with a checkpoint that isn't the one I verified earlier in the run. Bug? Can I just use it?**

This is allowed behavior, but the checkpoint needs vetting first. In the Access Transparency transparency log (beta), an inclusion proof shows that an event is in the log, and its response can carry a different checkpoint (signed statement of the log's contents) from yours.

Before verifying anything against it, do three things. Compare its first line byte for byte with your derived origin, `axt.anthropic.com/<your organization UUID>`. Verify its signatures from every required key. Finally, connect it to your checkpoint history with a consistency proof. Once those pass, you can walk the event's audit path up to its root hash.